**Q: I'm about to set up the litigation-legal plugin from anthropics/claude-for-legal. Will I have to type out our escalation matrix and style guide from memory?**

You shouldn't have to. The plugin's setup skill, `/cold-start-interview`, tells Claude to assume such material is already written down somewhere: a company description, playbook, escalation matrix, style guide, handbook, jurisdiction list or matter portfolio. Claude is instructed to ask for a link or a paste before asking you to type anything from memory. For anything longer than a sentence, the default ask is "Paste a link or a doc, or give me the short version." In the skill's words, an interviewer who makes people re-type what they've already written "has failed the first job of an interviewer."